A mistyped path to an MCP server file can go unnoticed when you register the server with Claude Code, then surface in the middle of a session as missing tools. That happens because registration stores the start command without executing it. The success message from `claude mcp add` should be read in that light: the line starting with `Added` reports a saved command, not a working server. Its companion line, starting with `File modified:`, tells you the full path of the file Claude Code wrote, such as `~/.claude.json` in your home folder at user scope.